**Error-Handling Audit of a Go Tool Runner Program**

An auditor tracing `error` values through a program built on the Anthropic Go SDK's beta tool runner, which runs Claude's tool use loop automatically, has four places to look. Three of them involve an error and one does not.

**Where your code produces the error.** The handler is the function that carries out the tool. It receives a `context.Context` plus the typed input struct, and its results are `(anthropic.BetaToolResultBlockParamContentUnion, error)`. A successful text result fills `OfText` and returns `nil`:

```go
type StockInput struct {
    Item string `json:"item" jsonschema:"required,description=The item name"`
}

func checkStock(ctx context.Context, input StockInput) (anthropic.BetaToolResultBlockParamContentUnion, error) {
    return anthropic.BetaToolResultBlockParamContentUnion{
        OfText: &anthropic.BetaTextBlockParam{
            Text: fmt.Sprintf("There are 12 units of %s in stock", input.Item),
        },
    }, nil
}
```

**Where building the tool can fail.** `toolrunner.NewBetaToolFromJSONSchema` accepts a name, a description and the handler, in that order. Its error must be examined before the tool goes anywhere else.

```go
stockTool, err := toolrunner.NewBetaToolFromJSONSchema(
    "check_stock", "Get the stock level for an item", checkStock)
if err != nil {
    log.Fatal(err)
}
```

**Where there is nothing to check.** `client.Beta.Messages.NewToolRunner` yields the runner alone. An audit should flag `runner, err :=` on this line as a mistake. Below, `params` is an `anthropic.BetaMessageNewParams` holding the model, token limit and messages.

```go
runner := client.Beta.Messages.NewToolRunner(
    []anthropic.BetaTool{stockTool},
    anthropic.BetaToolRunnerParams{BetaMessageNewParams: params, MaxIterations: 5},
)
```

**Where running the loop can fail.** `RunToCompletion` runs until Claude gives its final response. It returns that response as a `*BetaMessage`, together with an error that needs testing before the message is read.

```go
message, err := runner.RunToCompletion(context.Background())
if err != nil {
    log.Fatal(err)
}
```